# `match.hosts` of a Bundle Domain

`match.hosts` is the array of strings that names the hosts covered by a Bundle Domain, a network rule of a Claude Tag Bundle created with the beta Claude API's Create Bundle Domain endpoint. An entry takes one of two forms: a hostname, or `*.` followed by a domain. The wildcard form reaches the hosts under the domain and leaves out the domain itself.

```json
{
  "action": {"type": "allow"},
  "match": {"hosts": ["*.example.com"]}
}
```

This rule applies to hosts under `example.com`, while `example.com` remains uncovered.